# Which request form lists session resources on your platform?

The beta List Session Resources operation, `GET /v1/sessions/{session_id}/resources`, returns the resources of a Managed Agents session. It has three documented curl forms. All three send `anthropic-version: 2026-10-21` and `anthropic-beta: managed-agents-2026-04-01`, and they differ in URL, credentials and how the workspace is named.

**If you call the Claude API directly,** use `api.anthropic.com` and present your API key as a bearer token.

```bash
curl https://api.anthropic.com/v1/sessions/$SESSION_ID/resources \
    -H 'anthropic-version: 2026-10-21' \
    -H 'anthropic-beta: managed-agents-2026-04-01' \
    -H "Authorization: Bearer $ANTHROPIC_API_KEY"
```

**If you use Claude Platform on AWS,** the host contains your AWS region, the request is signed with AWS SigV4 (AWS's request-signing scheme), and the workspace travels in the `anthropic-workspace-id` header.

```bash
curl https://aws-external-anthropic.$AWS_REGION.api.aws/v1/sessions/$SESSION_ID/resources \
    -H 'anthropic-version: 2026-10-21' \
    -H 'anthropic-beta: managed-agents-2026-04-01' \
    --aws-sigv4 "aws:amz:$AWS_REGION:aws-external-anthropic" \
    --user "$AWS_ACCESS_KEY_ID:$AWS_SECRET_ACCESS_KEY" \
    -H "x-amz-security-token: $AWS_SESSION_TOKEN" \
    -H "anthropic-workspace-id: $ANTHROPIC_AWS_WORKSPACE_ID"
```

**If you use Google Cloud (Anthropic managed),** the project and the workspace ID are both segments of the URL path, and the bearer token is printed by `gcloud`.

```bash
curl https://claude.googleapis.com/v1/projects/$ANTHROPIC_GOOGLE_CLOUD_PROJECT/locations/global/workspaces/$ANTHROPIC_GOOGLE_CLOUD_WORKSPACE_ID/invoke/v1/sessions/$SESSION_ID/resources \
    -H 'anthropic-version: 2026-10-21' \
    -H 'anthropic-beta: managed-agents-2026-04-01' \
    -H "Authorization: Bearer $(gcloud auth application-default print-access-token)"
```

The quickest way to tell the forms apart is the `Authorization` header. The direct form fills it with an Anthropic API key, the Google Cloud form fills it with a `gcloud` access token, and the AWS form doesn't write it by hand, relying on the `--aws-sigv4` and `--user` options plus a session token header. Every URL ends in the same `/v1/sessions/$SESSION_ID/resources` path.